**Data sourcing notes for a monthly Claude Enterprise summary email**

The head of IT at a Claude Enterprise (claude.ai) organization wants a monthly email with four blocks. These notes record where the Admin API and its related analytics APIs supply each one.

**Block A: which custom roles does each group carry?** A custom role is a role defined by the organization that grants a set of permissions, and it can be attached to a group. Calling `GET /v1/organizations/rbac_groups` returns the groups along with the roles attached to each, while `GET /v1/organizations/rbac_groups/{rbac_group_id}` does so for one group.

**Block B: what does each role permit?** List the roles at `/v1/organizations/rbac_roles`, fetch one at `/v1/organizations/rbac_roles/{rbac_role_id}`, and read what it grants at `/v1/organizations/rbac_roles/{rbac_role_id}/permissions`. These three `GET` endpoints are the complete custom-role surface, and Claude Console (Claude Platform) organizations do not have them.

**Block C: usage and cost.** Two options are open to Claude Enterprise: the Usage and Cost Analytics API and the Claude Enterprise Analytics API. If the email is later extended to a Claude Console organization, only the Usage and Cost Analytics API applies there.

**Block D: IP allowlist.** The IP allowlist endpoints are available to both organization types and are in beta, so the block should be labeled accordingly.

**A request we declined.** The head of IT asked for a "fix this" button beside blocks A and B. The Admin API reads custom roles and their group attachments but changes neither. The email will link to claude.ai organization settings (https://claude.ai/admin-settings), where both are managed.